Thinking blocks written by Claude Fable 5.2 or Claude Mythos 5.2 did not survive a move to a different model. At the November 9, 2026 launch, no other model read those blocks, so the Claude API dropped them on a switch. The request did not fail and no error was returned. This was one of four changes from Claude Fable 5.1 that the release notes said could break code.